Seeing which approvals are pending and finding a team member are two requests that Claude can take from a user of the Light finance platform. They become available once the user has connected the Light connector, which is listed in the Claude marketplace. Among the tool names given for that connector are `approve_task` and `get_user_details`.